**My tools return free-form text. If I set a response schema with JSON outputs on the Claude API, do I have to reshape those tool results to match it?**

No. The schema you send in `output_config.format` applies only to Claude's direct output. Three things fall outside it: tool calls, tool results and thinking. Your tools can keep returning what they return today.

The same boundary means Claude can think freely and still deliver structured output in its final response. It also means the response schema does nothing for the inputs Claude passes to your tools. For those, use strict tool use (`strict: true` on tools), the other structured outputs feature, which guarantees schema validation on tool names and inputs.